Connecting Claude Code to external tools through Model Context Protocol (MCP) servers starts with deciding who should get each server. If you want to keep a server to yourself, put it in the global, uncommitted `~/.claude.json`. If the whole team should use it, configure it in the project-only file that gets committed with the repository, which is `.mcp.json` at the repository root.